**JSON outputs and strict tool inputs: two streaming patterns**

JSON outputs (`output_config.format`) and strict tool use (`strict: true` on a tool) are the two Claude structured outputs features, and a stream delivers them differently. JSON outputs arrive one key and value at a time. Strict tool inputs have two possible patterns: one parameter at a time, or everything together at the end of the call. For both features, the size of the pieces might change, so a client shouldn't rely on a fixed size.